**What proves that a Claude Managed Agents turn is over**

Reaching the end of `for event in stream:` with no exception says nothing about whether the agent has finished, because the SSE connection can close cleanly mid-turn, and it can also fail outright. The proof is a status event that the client actually read. A Python check for it looks like this:

```python
def turn_is_over(event) -> bool:
    if event.type == "session.status_terminated":
        return True
    return (
        event.type == "session.status_idle"
        and event.stop_reason.type != "requires_action"
    )
```

Until some event passes that check, the client reconnects by calling `client.beta.sessions.events.stream(session_id=session.id)` again.